**Adding specialized knowledge to a plugin command**

When a Claude Code plugin command needs domain knowledge, for instance standards for documenting an API, its prompt can name a skill bundled in the plugin. Naming it serves as a hint that Claude should invoke it, as in this line from Anthropic's example:

```markdown
Use the api-docs-standards skill to ensure documentation includes:
```

The requirement is a definition of that skill in the plugin's `skills/` directory. The plugin-features reference in the plugin-dev plugin's command-development skill covers this under "Invoking Plugin Skills".